Learning the Claude Managed Agents API surface through realistic, end-to-end workflows is the purpose of the guided tutorials in Anthropic's Managed Agents cookbooks. Readers can take them in any sequence, since no strict order applies. One of them, however, presents every API shape that the remaining tutorials build on, which makes it a good place to begin: `CMA_iterate_fix_failing_tests.ipynb`.